# Questions and answers on Teams and file sharing in the local Microsoft 365 connector

These answers apply to the local Microsoft 365 connector for Claude Desktop, whose tools depend on the Microsoft Graph scopes in its entry's `scope` field.

**Why does searching 1:1 chats need a channel scope?** `chat_message_search` is one tool for 1:1 chats, group chats, and channels, and it needs both `Chat.Read` and `ChannelMessage.Read.All`. The latter requires tenant-admin consent.

**What works with `Chat.Read` alone?** Claude can list the user's chats and their members with `teams_list_chats` and read the messages with `read_resource`.

**How does Claude reach a channel thread?** `teams_list_teams` and `teams_list_channels` list the user's teams and a team's channels, given `Team.ReadBasic.All` and `Channel.ReadBasic.All`. With `ChannelMessage.Read.All`, `teams_list_channel_messages` then lists the channel's messages or the replies in one conversation.

**Which scope lets Claude reply in a channel?** That is `ChannelMessage.Send`, which covers posting and replying in channels.

**Does `ChatMessage.Send` start new chats?** It posts messages in existing chats. Starting a 1:1 or group chat takes `Chat.Create`.

**Can Claude copy a file's existing sharing link into a Teams message by using `sharepoint_list_sharing_links`?** No, because that tool leaves out each link's address. It does tell Claude which sharing links the file has, what each permits, who can use it, and its expiry. Making a sharing link for a file is a write action under `Files.ReadWrite.All`.